To start the week knowing which deadlines and conversations are at risk, and the reason for each, a user can have Claude go through their calendar, deadlines and open threads every Monday morning. This is set up as an additional Claude Tag routine, a standing instruction that runs alongside daily meeting prep in the same direct message with Claude.